# Lab: observe which prompts trigger a tool call

In this lab you send four prompts to the Claude API with the Python SDK and inspect the replies. The request offers one custom tool and omits `tool_choice`, so the default `{"type": "auto"}` applies and Claude is free to ignore the tool.

```python
client = anthropic.Anthropic()

tools = [{
    "name": "get_weather",
    "description": "Get the current weather for a given location.",
    "input_schema": {
        "type": "object",
        "properties": {"location": {"type": "string"}},
        "required": ["location"],
    },
}]

prompts = [
    "What's the weather in San Francisco?",
    "Why does hail form?",
    "Write a haiku about rain.",
    "What's the weather?",
]

for prompt in prompts:
    response = client.messages.create(
        model="claude-opus-5-6",
        max_tokens=1024,
        tools=tools,
        messages=[{"role": "user", "content": prompt}],
    )
    print(prompt, response.content)
```

**Predict before running.** Under `auto`, Claude calls a tool when two conditions hold: the request maps to the tool's described capability, and the answer isn't already in context. Prompt one meets both. Prompt two asks for stable knowledge and prompt three is a creative task, so expect direct replies, as with conversational turns.

**Identify a call.** Look for a block with `"type": "tool_use"`, an `id` resembling `toolu_01A09q90qw90lq917835lq9`, a `name`, and an `input` object.

**Study prompt four.** The required `location` is absent. Claude might ask for it, or it might return a call whose `input` names a place you never typed, such as `"location": "New York, NY"`.

**Extension.** Repeat prompt four with a Claude Sonnet model. Models in that family might infer a reasonable value where one is missing. They might also ask, especially when prompted to think before outputting a tool request, so try the prompt with and without that instruction. The outcome isn't guaranteed, so run it several times.